**"Path not found" with an error code**

Seeing `Path not found: /home/user/my-plugin/skills (skills, ELOOP)` in the output of `claude plugin list` does not mean the operating system answered "not found". The parentheses hold the component name and the code the system returned when Claude Code asked whether the path exists. Open `/plugin` and the identical problem is phrased as `skills path couldn't be checked: /home/user/my-plugin/skills (ELOOP)`, the path-could-not-be-checked error.